One model choice can keep automatic context summaries available across Claude Models on Google Cloud (Google managed) and both Microsoft Foundry hosting variants, provided it comes from the narrowest list. That list is the complete one for Microsoft Foundry (hosted on Azure), and the Google-managed offering and Microsoft Foundry (hosted on Anthropic) include all of it. For threshold compaction (Messages API, beta) it holds Claude Haiku 5.5, Claude Sonnet 5, 5.5 and 5.6, and Claude Opus 4.8, 5 and 5.5.